Two clients, two clouds: consultant Ingrid runs agents for one company on AWS and for another on Google Cloud. Her helper function adds the workspace ID the same way for both, and she suspects that one of them is wrong.

The request patterns for Update a Credential, the beta endpoint (`anthropic-beta: managed-agents-2026-04-01`) that edits a credential in a vault, place the workspace differently. On Claude Platform on AWS, a header names it:

```bash
-H "anthropic-workspace-id: $ANTHROPIC_AWS_WORKSPACE_ID"
```

On Google Cloud (Anthropic managed), the workspace ID is a segment of the URL path:

```
https://claude.googleapis.com/v1/projects/$ANTHROPIC_GOOGLE_CLOUD_PROJECT/locations/global/workspaces/$ANTHROPIC_GOOGLE_CLOUD_WORKSPACE_ID/invoke/v1/vaults/$VAULT_ID/credentials/$CREDENTIAL_ID
```

Ingrid's helper therefore needs a branch. For the AWS client it adds the header. For the Google Cloud client it inserts the ID after `/workspaces/`, and that request pattern sends no workspace header.